A note that reads easily on a phone screen is short, well spaced and built for quick reference. Users get that result by asking Claude to put quick-reference information first, to abbreviate, and to separate lines and sections with HTML breaks. Such instructions are worth including because the structure that suits an ordinary file output may not suit Apple Notes.